**Q: If I hand Claude for M365 a gateway token, how long does it hang onto it? Is it different when the token comes from a bootstrap endpoint?**

It is different. A gateway token or API key that you configure yourself as the administrator is held until you change it.

A gateway token that comes from a bootstrap endpoint is fetched again at several points:

- each time the add-in loads
- shortly before any expiry that the endpoint declares, and then at growing intervals for as long as that fetch keeps failing
- after the gateway rejects a request as unauthorized

The pre-expiry fetch depends on the endpoint declaring an expiry, while the fetches at load and after an unauthorized response happen either way.